**Claude answered "what's the capital of France" with no reasoning. Bug?**

*Brand new here. I turned on adaptive thinking, sent a simple smoke-test question, and got only text. Did my setup fail?*

Most likely it worked. With adaptive thinking on the Claude API, Claude skips thinking on requests that it can answer directly, and a trivia question is a natural candidate. This is the most likely cause whenever a response has no thinking block.

Try a harder problem as your test. If real requests needed more reasoning than they got, raise effort, though no effort level guarantees a block. Write your parser to accept responses with or without one by picking blocks by `type`. Less likely causes include a forced `tool_choice` or a thinking setting changed during a tool loop.